A wholesale bakery's overnight Python job was still connected at dawn, though its HTTP timeout was set to twenty seconds. It polls Claude Managed Agents events for the morning's baking schedule, and the developer is considering a swap from `requests` to `httpx`.

The swap would not help. Both `requests` `timeout=(c, r)` and `httpx.Timeout(n)` are per-chunk read timeouts that reset with every byte. A connection that trickles data can block indefinitely under either one.

A hard deadline on raw-HTTP polling needs `time.monotonic()` tracked at the loop level, with an explicit exit:

```python
import time

deadline = time.monotonic() + 300
for chunk in read_chunks():  # the job's own raw-HTTP reader
    if time.monotonic() > deadline:
        raise TimeoutError("deadline passed")
    handle(chunk)            # the job's own handler
```

The preferred route avoids hand-rolled HTTP and uses the SDK's `sessions.events.stream()` and `sessions.events.list()`.